**Recurring champion chores on a schedule**

Because scheduled tasks, a research preview feature, run in the cloud with nobody watching, the Champion Kit plugin words its `/schedule` lines cautiously: reporting is limited, no edits are made, and the session is told not to call connectors. Its README asks users to leave that wording intact and strip out every connector they can on pasting. The lines cover two weekly digests (patterns and questions), two monthly jobs (a stale guidance check and a lead update draft) and a quarterly maturity check. Claude Code users get them from `/champion-kit:routines`.